The `custom-connector` skill, part of the Claude for Manufacturing plugin, never accepts a credential in conversation. When connecting a manufacturing system calls for credentials, their source is the customer's IT team, and they arrive through a secure path. The skill names three places where they may not appear: "Never in a skill file, a prompt, or the chat". Its quick start repeats the rule with the step "Handle credentials narrowly. They never enter the conversation".